**The `data` envelope in the Asana REST API**

`data` is the wrapper key for payloads in the Asana REST API, as described by the asana-api skill's reference in anthropics/claude-tag-plugins. Reads come back inside it, and writes are sent inside it. A write may also carry an `options` sibling, which holds `opt_fields` or `opt_pretty`. Failures use a different key, `errors`, whose value is a list.

```
read response:   {"data": ...}
write body:      {"data": {...}}
optional sibling {"options": {...}}
error response:  {"errors": [...]}
```